`guest_policy`, the Claude Tag setting for what Claude does while a Slack guest is in a channel, can end sessions when it changes. A change on a channel can end that channel's running sessions, even when Set Up Slack Channel makes it. They end in the background, and the response doesn't wait. A change on a workspace ends nothing right away, but a session in a channel that inherits the policy can end when it next receives a message. The Claude Tag API is in beta for Claude Enterprise organizations only.